**Q: Why does the payroll-prep skill want to know how my uploaded timesheet handles lunch?**

The question exists to prevent an underpayment. The payroll-prep skill in Anthropic's Small Business plugin tells Claude to ask which convention an uploaded sheet uses for breaks. Some sheets already net out lunch from the hours shown. If such a sheet is processed as though it doesn't, everyone is shortchanged by half an hour a day. The skill's timesheet intake reference says this one question "prevents the most common upload error there is."